A deputy general counsel wants a single document on a supplier to bring to a meeting, and she asks what it will contain. The vendor-check skill of Anthropic's Legal Productivity Plugin, in the anthropics/knowledge-work-plugins repository, produces a consolidated report that opens with the search date, the sources checked and the sources unavailable. Five sections follow. Relationship Overview gives the full legal name, relationship type and CRM status if available. Agreement Summary covers each agreement's dates and key terms, and where the executed copy is stored. Gap Analysis compares what is in place with what may be needed. Upcoming Actions lists approaching expirations or renewal deadlines, required agreements not yet in place and possible amendments. Notes holds relevant context from the email and chat searches.